**Suppose a Claude Managed Agent writes and runs a script inside the session. Could that script print out my GitHub PAT or send it somewhere?**

No. The PAT that you pass as `authorization_token` on a `github_repository` resource is never placed inside the session container. Code running there, including anything the agent writes itself, therefore cannot read the token or exfiltrate it. Git operations still succeed because an Anthropic-side git proxy injects the token after a request has left the sandbox.

The Managed Agents API doesn't hand the token back either: `authorization_token` is never echoed in API responses. If your application needs the value again later, keep your own copy of it, since the session's resources won't return it.